**Why a dispatched session started in plan mode instead of `acceptEdits`**

You are in plan mode in Claude Code, press `←` to background the session and open agent view (a research preview), and dispatch into a project configured for `acceptEdits`. The new session comes up in plan mode anyway. The cause is where the setting lives: values in the project's `.claude/settings.json` or `.claude/settings.local.json` are rejected when they are more permissive than the originating session's mode. The same value in `~/.claude/settings.json` is honored and gives `acceptEdits`. The setting in question is `permissions.defaultMode`.